**Q: What history does the Operations Command Center show, and won't it be blank on day one?**

The Trend panel that morning-plant-pulse builds in the Claude for Manufacturing plugin covers the last 14 and 30 days. It shows OEE and its three components, output against plan and downtime minutes, plus week-over-week movers. All of it comes from stored day records, one per production day. A day with no data appears as a gap, never as a zero. On a first run the skill back-fills the days that the exports fully cover, so the trend can open with history. With nothing to back-fill, the panel says there is no history yet, and week-over-week is skipped rather than shown empty.